**Fixing a date on a page Claude published**

The volunteer schedule that Claude built for a museum's education team lists the school tour on the wrong day. Bertrand, a coordinator, didn't make the original request, and he is about to ask for a whole new page in a fresh thread.

He can have the existing page updated instead. The schedule is a Claude Tag artifact, a web page hosted on claude.ai whose link Claude posted in a Slack thread. There are two ways to change it:

1. Ask Claude in the Slack thread, for example, "Move the school tour to Thursday."
2. Send Claude a comment on the page, which anyone who can post in the channel can do.

Bertrand can post in the education channel, so he leaves Claude a comment on the schedule with the correct day.